**Handover note: how our Java service starts Managed Agents sessions with input data**

You are taking over the job that has a Claude Managed Agents session (beta) read a CSV. It uses the Anthropic Java SDK, and these are the parts worth knowing before you edit it.

The agent and the environment are created once during setup, and the job only refers to their IDs. By the time the session is built, the CSV has been uploaded and `file` holds the result. Everything that the session needs goes on a single builder:

```java
var session = client.beta().sessions().create(SessionCreateParams.builder()
    .agent(agent.id())
    .environmentId(environment.id())
    .asyncTools(BetaManagedAgentsSessionAsyncToolsEnabledParams.builder().build())
    .addResource(BetaManagedAgentsFileResourceParams.builder()
        .fileId(file.id())
        .mountPath("/data.csv")
        .build())
    .build());
```

The `.addResource(...)` part is the mount. `fileId` says which upload to use, and `mountPath` says where it appears, which for us is `/data.csv`.

We attach at creation because the input is known before the work begins. If a later feature has to supply a file after the session has opened, you do not need a new session. The SDK's other route is `client.beta().sessions().resources().add(session.id(), ...)`, which is fed by the same `BetaManagedAgentsFileResourceParams` built with `.fileId(file.id())`.

The imports can mislead you. Three class names contain "File", yet they come from two packages:

```java
import com.anthropic.models.beta.files.FileListParams;
import com.anthropic.models.beta.files.FileUploadParams;
import com.anthropic.models.beta.sessions.BetaManagedAgentsFileResourceParams;
```

The upload and list params belong to `files`, while the resource params belong to `sessions`.

One consequence of mounting reaches the reporting code. The session's file list contains the mounted CSV along with the outputs, so that code skips entries with `if (!entry.downloadable().orElse(false)) continue;`.